Value proved within weeks, on one specific operational problem, and expansion only afterward: this is how the retail organizations leading in AI each proceeded, by Anthropic's observation. Shopify, L'Oréal and Lotte Homeshopping are the examples offered for it. The observation is from Anthropic's claude.com article "How leading retailers are turning AI pilots into enterprise-wide transformation".